Ben manages a tutoring agency that depends on a piece of software he does not see mentioned anywhere in his lead-ranking setup. He wants it included and wonders whether he is limited to the tools on the list.

The lead-triage skill in Anthropic's Small Business plugin says its named connectors "are the tested paths, not a wall." A connector links Claude to an outside tool; HubSpot, Apollo, and Clay are among those the skill names. When an owner wants to use a tool that isn't connected or listed, the skill tells Claude to offer `build-connector`.

`build-connector` checks the connector directory first and otherwise connects through Zapier. It never hand-builds against a raw API. Once the connection exists, Ben's tool joins the skill like any other optional connector, under the same approval gates. Those include never sending an email and never creating calendar events until the user approves.